**Q: My Windows app uses the Zoom Video SDK with breakout rooms. How do I find out when a user gets manager or participant rights in a room?**

The Video SDK calls breakout rooms subsessions, and `IZoomVideoSDKDelegate`, the callback interface your app implements, has two privilege callbacks for them. `onSubSessionManagerHandle` is called when the user gains subsession manager privilege. `onSubSessionParticipantHandle` is called when the user gains or loses subsession participant privileges. The Zoom plugin's delegate methods reference describes the manager callback only in terms of gaining the privilege, while the participant callback covers both directions.

```cpp
void onSubSessionManagerHandle(IZoomVideoSDKSubSessionManager* pManager) override {
    // user gained subsession manager privilege
}

void onSubSessionParticipantHandle(IZoomVideoSDKSubSessionParticipant* pParticipant) override {
    // user gained or lost subsession participant privileges
}
```